Study Description is a field in the Synopsis table (Section 1.1) of the NIH/FDA clinical trial protocol template that Anthropic's clinical-trial-protocol skill uses. It gives a short description of the protocol, including a brief statement of the study hypothesis, and should run to only a few sentences. The detailed schematic of all visits goes in Section 1.2, Schema, and the schedule of assessments goes in Section 1.3, Schedule of Activities.